After installing a plugin from Anthropic's life-sciences marketplace, a clinical research associate is unsure what to type so that the right workflow is picked up for his new drug study.

The description of the clinical-trial-protocol-skill lists the requests it is meant for. It should be used when a user says things like:

- "Create a clinical trial protocol"
- "Generate protocol for [device/drug]"
- "Help me design a clinical study"
- "Research similar trials for [intervention]"

The brackets stand for the user's own device, drug or intervention. The skill is also meant to be used when someone is developing FDA submission documentation for investigational products. For the associate, who wants a full study plan for a drug, "Generate protocol for" followed by the drug's name matches one of the listed phrases directly.